An engineer upgrading a real estate listing assistant keeps a table of each Claude feature and its data handling status. The row for online lookups says "eligible", and he assumes that this stays true when he moves to a newer tool version.

The row needs a version column. The web search tool, used on `/v1/messages`, is eligible for zero data retention (ZDR), with restrictions that apply to Covered Models, and it is eligible for HIPAA readiness. However, `web_search_20260209` and later versions, including `web_search_20260318`, are not eligible by default for Legacy ZDR, EFS ZDR, or HIPAA readiness.

The reason is dynamic filtering, in which Claude writes and runs code that filters search results before they reach the context window. The basic `web_search_20250305` version has no dynamic filtering. On the newer versions, setting `"allowed_callers": ["direct"]` on the tool turns it off.